**Q: What should my Python eval runner do if the Claude app answers correctly but the record has no `usage`? Write the row with a blank?**

**A:** Raise an exception and skip the write. When a case succeeds but a required field is missing, the runner should fail loudly so the fault cannot pass as a result. With `row` as your own result dictionary:

```python
for field in ("usage", "cost_usd", "latency_s"):
    if field not in row:
        raise ValueError(f"missing required field: {field}")
```

Run that check before the row is saved. A blank or default value hides problems such as a field-name mismatch or a failed lookup, and it later surfaces in reports looking like a measurement.